# Member and Maintainer in the MCP Project, Side by Side

Member and Maintainer are consecutive roles on the Contributor Ladder of the Model Context Protocol (MCP) project. A Member is an established, active contributor, and a Maintainer stewards a named area such as an SDK, a tool, a docs area or a group.

| | Member | Maintainer |
| - | - | - |
| Sponsor | Two Members or Maintainers from different organizations, or one Core Maintainer or Lead Maintainer | One Maintainer or Core Maintainer |
| Approval | No-objection | Core Maintainers |
| Where holders are recorded | Member lists in `modelcontextprotocol/access` | `MAINTAINERS.md` in `modelcontextprotocol/modelcontextprotocol` |

For Members, the lists in the access repository are the only roster, as no separate list is published.

A Member's duties are few. Members answer the issues and pull requests assigned to them, follow the Code of Conduct, and help new contributors get started when they can.

A Maintainer's duties are broader and fall into three groups:

- **The area.** Test stability, current documentation, the release process and milestone planning all belong to the Maintainer as parts of the area's operational health.
- **Decisions.** Escalated decisions get reviewed within the escalation timelines, and proposals are refined and weighed for ecosystem-wide impact before they reach Core Maintainers, the project-wide technical leadership.
- **People and representation.** Maintainers mentor Members, sponsor future Maintainers, speak for the area's users, and represent MCP externally on request. They also participate in roadmap and governance discussions and in the project's GitHub and Discord channels.